**EFS ZDR and Covered Models**

Enterprise Frontier Safeguards zero data retention (EFS ZDR), currently in beta, is one way to use Covered Models on the Claude API. Covered Models otherwise require 30-day retention, and they are Claude Fable 5.2, 5.1 and 5, Claude Mythos 5.2, 5.1 and 5, and Claude Opus 5.6. An organization must qualify for EFS and then set it up. Protected health information (PHI) must not be sent to a workspace that uses EFS.